**Account age and the preserved thinking 400**

The preserved thinking 400 on the Claude API reads ``Invalid `signature` in `thinking` block. The block is bound to a different conversation.`` It signals that the system prompt, tool list or an earlier message changed after a `thinking` block was produced. How long an account has existed does not rule the error out. On Claude Fable 5.2, Claude Mythos 5.2, Claude Opus 5.6 and Claude Sonnet 5.6, every account is checked. The remedy takes the same work everywhere: recover the failing request, then stop the harness (the application code that builds requests) from editing history.